The Clinical Trial Forecast style guide (Anthropic's anthropics/life-sciences repository) requires every headline claim in a report to be set in its evidence and in real-world examples. That means the primary source with its exact figure and condition, plus 2–3 named trials or programs, with ids, that actually did this or showed this number. The guide gives the reader's first questions as "is that real? have others done it? could this be a misread?". The report text answers the first two, and the verification pass handles the third.